**Checklist for a `@beta_tool` function (Anthropic Python SDK, beta tool runner)**

A `@beta_tool` function is a Python function that Claude's tool runner can execute. In idiomatic form, its parameters have type hints and optional ones have defaults, as in `attendees: list[str] | None = None`. Its docstring opens with a description and lists each parameter under `Args:`. It returns a `str`, for example from `json.dumps(...)`. On failure it raises, for instance a `ValueError`, and the tool runner wraps the error internally.

```python
@beta_tool
def create_calendar_event(
    title: str,
    start: str,
    end: str,
    attendees: list[str] | None = None,
) -> str:
    """Create a calendar event with attendees.

    Args:
        title: Event title.
        start: Start time in ISO 8601 format.
        end: End time in ISO 8601 format.
        attendees: Email addresses to invite.
    """
    if attendees and len(attendees) > 10:
        raise ValueError("Too many attendees (max 10)")
    return json.dumps({"event_id": "evt_123", "status": "created", "title": title})
```